**Serving customers on both clouds from one Go or Java codebase**

A single request shape covers both clouds when you register customers' buckets for Enterprise Frontier Safeguards (EFS) through the Claude Platform Admin API. The display name and user profile ID are sent the same way each time. One field holds an `aws` configuration for Amazon S3 or a `gcp` configuration for Google Cloud Storage. Go and C# call it `ProviderConfig`, Java and PHP call it `providerConfig`, and Python uses `provider_config`.